An engineering manager has to explain to his director why a sprint now includes rework on how their tool connects to Claude.ai. The director asks whether Anthropic dropped the old sign-in lookup arbitrarily or had a stated reason.

The stated reason appears in a draft deprecation announcement in the anthropics/claude-ai-mcp GitHub repository. According to the draft, Claude.ai removed the path-aware authorization server metadata fallback "as part of our adoption of the 2025-11-25 MCP specification." MCP is the Model Context Protocol, and the linked part of the specification covers authorization. The removal, effective January 8, 2026, applies to MCP servers that do not implement Protected Resource Metadata (PRM). The manager can therefore report that the change follows Claude.ai's move to that dated version of the specification, and that the draft asks servers whose OAuth broke to implement PRM as that specification defines it.